**Paying more for more relevant chunks**

More relevant chunks are available to a Retrieval Augmented Generation (RAG) pipeline whose builder accepts a costly method. Instead of cutting a document at equal lengths or at its headers, this approach applies natural language processing (NLP) techniques to bring related sentences or sections together into the same chunk. In Claude Academy's "Claude with Amazon Bedrock" course, the approach is called semantic-based chunking.